**Q: Task tools are off in my Claude Code session. Ways to enable them? Agent SDK too.**

There are three ways to opt in to the task-tracking tools (`TaskCreate`, `TaskGet`, `TaskUpdate`, `TaskList`, or `TodoWrite`) from the command line.

Export a variable before you start Claude Code:

```
CLAUDE_CODE_ENABLE_TODO_TOOLS=1 claude
```

Or name one of the tools in `--allowedTools`:

```
claude --allowedTools TaskCreate
```

Or list the tools in `--tools`. Be careful with this flag, because it restricts the session's built-in tools to the ones it names. Include the other built-in tools you use alongside the task-tracking ones, or the session won't have them.

In the Agent SDK, the `allowedTools` and `tools` options work the same way as the two flags, including the restriction that `tools` applies.